**Shaping a response when the model rejects a final assistant message**

Code that steers Claude's output by writing the first words of the reply fails with a 400 error on Claude Opus 5.6 and every other model outside the Claude 4.5 and earlier group. The first fix is structural: the last entry in the Messages API `messages` array should have the role `user`. The second depends on the goal, with structured outputs for schema-following JSON and the `system` field for other formats or skipping a preamble. These are the alternatives to a prefill.